At a senior center, one new volunteer starts within days while another waits for weeks, unsure whether a background check has even begun. The coordinator, Tom, walks each person through from memory, and steps get skipped.

He needs a written onboarding guide, and Claude can draft one. In Claude Academy's volunteer management example, the guide Claude produces is a step-by-step process stretching from the initial inquiry to the first assignment. It contains welcome materials, a full 4-week onboarding timeline with activities set out phase by phase, background check procedures and training modules. It also includes a 15-page volunteer handbook on policies, procedures, safety protocols and program information. To get his own, Tom would ask Claude for an onboarding system and name its parts, as the example prompt does: a welcome packet, a process document, training requirements and timelines, background check procedures and a handbook.